**Our alerting treats every Compliance API `rate_limit_error` as "we exceeded quota." Is there a 429 where that's wrong?**

There is one: the "server busy reading large transcripts" error. Only `GET /v1/compliance/apps/sessions/local/{session_id}/messages` returns it, possibly for a page of a very large session and with either `order` value. It is neither a rate limit nor a limit on your organization, so no request budget was exceeded.

Because it has the same 429 status and `rate_limit_error` type as real rate-limit responses, check `error.details.error_code`. Avoid matching the message text, which might be reworded. In Python, given the status code and parsed JSON body:

```python
def is_server_busy(status, body):
    details = body["error"].get("details") or {}
    return status == 429 and details.get("error_code") == "transcript_read_server_busy"
```